"Measure," "Section," "Explode," and "Restore this version" are controls in a Claude 3D Builds artifact, Claude's beta format for designing physical objects on Pro, Max, and Ultra plans. "Measure" checks a distance. "Section" or "Explode" shows the inside of the design. To return to an earlier version, click the version number at the top (such as v3), choose a version, and click "Restore this version."